Five Anthropic SDKs share one approach to giving a new client more than one middleware, meaning more than one piece of code that intercepts requests and responses: they put the items in a bracketed list at client creation. Four of the five call the setting `middleware`, with punctuation that follows the language. PHP writes `'middleware' => [$first, $second]`, Ruby and TypeScript write `middleware: [first, second]`, and Python writes `middleware=[first, second]`. C# is the one that uses another name:

```text
Handlers = [first, second]
```